A forum moderation tool summarizes long threads through Claude Message Batches, which run many Messages API requests asynchronously. The developer wants to retry the declined summaries, opens the batch results to copy out the prompts, and finds that they aren't there.

Batch results don't include the original request. Each result entry does carry the `custom_id` given at submission, so the application has to keep its prompts and look each one up by that ID. In Python, a dictionary keyed by `custom_id` does the job:

```python
prompts = {
    "thread-1": "Summarize this thread: ...",
    "thread-2": "Summarize this thread: ...",
}

for entry in client.messages.batches.results(batch_id):
    result = entry.result
    if result.type == "succeeded" and result.message.stop_reason == "refusal":
        original = prompts[entry.custom_id]
```

Here `client` is `anthropic.Anthropic()` and `batch_id` identifies a batch that has ended. The recovered prompt becomes the user message of the retry.